**Q: We're building our first agent at a lending company, and my lead says we can add logging and tracing after launch once we see what breaks. Is that reasonable?**

Anthropic's guidance points the other way. Its October 30, 2025 article "Building AI agents for financial services" advises building observability and traceability into agentic solutions from day one, meaning the ability to see what an agent is doing and to trace its actions.

The article gives two reasons of different strength: "You'll want it simply from a troubleshooting perspective, but you'll definitely need it from a regulatory one." Your lead is thinking about the first reason, debugging. The second, the regulatory need, is the one the article treats as definite for financial services.